**Keeping a higher level's MCP server away from your members**

When a tenant in Claude for Government delivers an MCP (Model Context Protocol) server that one organization doesn't want, the organization owner has no way to delete the tenant's entry. What the owner can do, as long as the **Connectors** card isn't locked from above, is click **Add connector**, type the identical name, and leave every product unticked. The setting that lists the products is **Apply to**, and leaving it empty stops the inherited connector from reaching members at that level.